**Why would I reserve room for three pods when `kubectl` shows only two for the MCP tunnel stack?**

The third slot is for rollouts. In a Claude Enterprise MCP tunnel deployment on Kubernetes, two pods run in steady state, and a rollout adds one more. Every pod requests 1 CPU and 1 GiB of memory. Steady state therefore requests 2 CPUs and 2 GiB, while a rollout brings the total to 3 CPUs and 3 GiB. The prerequisite is a cluster with room for all three pods, so size your capacity for the rollout figure rather than for the two pods that you normally see.